**Why a passing typecheck does not confirm a change in the copilot-kit-ag-ui demo**

To show that a change to Anthropic's copilot-kit-ag-ui finance assistant works end-to-end, Claude is told to build the actual server and exercise it. Running `npm run typecheck` is left to CI (continuous integration) and does not count as evidence that the change works. This guidance comes from a Claude Code skill shipped with the demo under `managed-agents/` in the claude-quickstarts GitHub repository, and that skill is named `verify`.